Each time a build finishes, Hana wants her release bot to leave a note on the matching Zoom task, remove its outdated notes and read what teammates have written there.

The permissions for this are Zoom's classic OAuth scopes for task comments, where a scope is a named permission granted to an app. The Zoom plugin in Anthropic's knowledge-work-plugins repository lists four in `classic-scopes.md`:

```
tasks_comment:read
tasks_comment:read:admin
tasks_comment:write
tasks_comment:write:admin
```

The two read scopes cover "Get a task's comments". The two write scopes cover "Add a comment to task" and "Delete a task's comment". The `:admin` versions are described in terms of the account's task comments, and the others in terms of the user's. Hana's bot posts and deletes under a write scope, and the call for fetching comments is listed under the read scopes.